**Practice problem: turning chart screenshots into written reports overnight**

*Setup.* An analyst has screenshots of sales charts plus written notes for many regions. Each region needs a multistep analysis that ends in a finished report. The whole job is estimated at 5 million input tokens and 2 million output tokens, with no prompt caching. The analyst proposes Claude Fable 5.2 through the Batch API.

*Question 1: Can the model read the screenshots?* Yes. Claude Fable 5.2 accepts text and images as input. It returns text, so each report arrives as text.

*Question 2: Does the model suit the job?* It does. Claude Fable 5.2 targets demanding reasoning and long-horizon agentic work, which includes hours-long agent sessions, multistep deep research, and analysis that ends in a document, spreadsheet, or deck. Its $8 input and $40 output prices per million tokens are twice those of Claude Opus 5.6 ($4 / $20).

*Question 3: What does batching save?* Batch API requests are 50% off the base price, and on Claude Fable 5.2 that discount covers input and output alike. At base prices the job costs 5 × $8 + 2 × $40 = $120. Batched, it costs $60.

*Question 4: Can one report run to 250k tokens?* Claude Fable 5.2's listed max output is 128K tokens, which is the synchronous Messages API limit. A beta header for the Message Batches API, `output-300k-2026-03-24`, allows up to 300k output tokens, and it applies to Claude Opus 5.5, Opus 5, Opus 4.8, Opus 4.7, Opus 4.6, Sonnet 5.5, Sonnet 5, Sonnet 4.6, and Haiku 5.5. Claude Fable 5.2 isn't among them, and neither are Claude Opus 5.6 and Claude Sonnet 5.6. The analyst should split such a report into parts or pick a listed model.